`CLAUDE_RUNNER_ORDER_SERVER_TIME` carries the server time taken from the HTTP `Date` header of the orchestrator's poll response. The `spawn-runner` hook receives it in Claude Code self-hosted environments, which are in public beta on Team and Enterprise plans. When the hook verifies the `exp` of the work-order JWT, the signed token a new runner registers with, it should compare against this value instead of the local clock in order to tolerate skew. The variable is empty when the gateway omitted the header.